Live streaming in the Zoom Video SDK for Windows has two accessors on `IZoomVideoSDK`: `getLiveStreamHelper()` and, for incoming streams, `getIncomingLiveStreamHelper()`. Phone features are reached with `getPhoneHelper()`, live transcription with `getLiveTranscriptionHelper()`, CRC with `getCRCHelper()`, whiteboards with `getWhiteboardHelper()` and subsessions with `getSubSessionHelper()`. An application that needs an `IZoomVideoSDKRTMSHelper*` for real-time media streams calls the spelled-out method `getRealTimeMediaStreamsHelper()`. All of these names come from the Zoom plugin's Windows API reference in anthropics/knowledge-work-plugins. Here `sdk` is an `IZoomVideoSDK*`.

```cpp
IZoomVideoSDKRTMSHelper* rtms = sdk->getRealTimeMediaStreamsHelper();
IZoomVideoSDKPhoneHelper* phone = sdk->getPhoneHelper();
```